"She built a great shift-planning helper for Claude before she moved on. Is it still listed anywhere?" a manager at a ski resort asks. The developer pastes an ID from an old chat message into a lookup, gets zero results with no error, and nearly answers no.

The right lookup is `GET /v1/organizations/plugins` in the Plugins API for Claude Enterprise organizations, with the person's `user_`-prefixed ID passed as `owner_user_id`. It finds a member's plugins even after the member leaves the organization. It requires an Enterprise Admin API key with the `read:plugins` scope.

The empty result proves little, though. An `owner_user_id` that matches nothing in the organization returns an empty page instead of an error, and so does an unmatched `marketplace_id`. A mistyped ID therefore looks the same as a member who owns no plugins, and the developer should confirm the ID before replying.